**Q: New to Claude Managed Agents here. How do I see my coordinator and its subagents typing live in Python?**

Use one stream per thread, because a connection previews only the thread it reads. Open the session-level stream with `event_deltas` for the coordinator, and fold `event_start`, `event_delta` and `agent.message` into a preview snapshot, with one accumulator per connection. When `session.thread_created` arrives, start a background thread for that child immediately, since missed deltas are never replayed. This is a beta feature, and deltas on thread streams need `anthropic>=0.118.0`.

```python
import threading
from anthropic.lib.sessions import accumulate_managed_agents_event

BETAS = ["managed-agents-2026-04-01"]

def watch_child(thread_id):
    with client.beta.sessions.threads.events.stream(
        thread_id, session_id=session.id,
        event_deltas=["agent.message"], betas=BETAS,
    ) as thread_stream:
        for ev in thread_stream:
            if ev.type == "event_delta":
                print(ev.delta.content.text, end="")
            elif ev.type in ("session.thread_status_idle",
                             "session.thread_status_terminated"):
                break

snapshot = None
with client.beta.sessions.events.stream(
    session.id, event_deltas=["agent.message"], betas=BETAS
) as stream:
    for ev in stream:
        if ev.type in ("event_start", "event_delta", "agent.message"):
            if ev.type == "event_delta":
                print(ev.delta.content.text, end="")
            snapshot = accumulate_managed_agents_event(snapshot, ev)
        elif ev.type == "session.thread_created":
            threading.Thread(target=watch_child,
                             args=(ev.session_thread_id,), daemon=True).start()
        elif ev.type in ("session.status_idle", "session.status_terminated"):
            break
```